Two out of three federation settings are not enough. If a deployment provides a rule ID and a JWT but omits the organization, and no profile is active, the Anthropic SDK skips the Workload Identity Federation exchange and reports missing credentials. Leaving out either of the other two has the same result. Configuring a profile solves it, and so does setting the full trio: `ANTHROPIC_FEDERATION_RULE_ID`, `ANTHROPIC_ORGANIZATION_ID`, and one of `ANTHROPIC_IDENTITY_TOKEN_FILE` or `ANTHROPIC_IDENTITY_TOKEN`.